**We're moving our sign-in with Claude app from ES256 to RS256. Do users who logged in last week keep getting ES256 ID tokens when we refresh?**

They don't. A refresh uses whatever signing algorithm the app is set to, regardless of the algorithm in force at the original sign-in. When your switch in the Claude Console has taken effect, refreshing with last week's refresh token yields an ID token signed with RS256, provided the refresh's scopes include `openid`.

So avoid storing an expected algorithm per user or per session. Your validation of refreshed ID tokens has to handle the new algorithm for existing users as well as new ones. Outside the switch itself, accept only the algorithm the app is set to. Signing in with Claude is in beta, and its behavior can change.